After a confusing week of plugin problems, an IT manager at a video production house reached for the broadest switch in Claude Code managed settings. The next morning, the company's own check that blocked certain commands let them through, and editors reported missing status lines.

He had set `disableAllHooks` to `true`, the widest control over mods, the plugins that run code inside Claude Code. In managed settings it stops the mods in every installed plugin, including the organization's own. It also turns off every hook in settings files, so a `PreToolUse` hook in managed settings no longer blocks anything. Custom status lines and `/goal` stop working as well. Mods built into Claude Code aren't affected.

The setting fits when the goal is no installed mods and no hooks at all. To refuse only users' mods and keep settings hooks, he would set the built-in guard's `allowManagedModsOnly` option instead.